A small rural law school clinic keeps its case files in folders on a laptop and has no case management subscription. Its director assumes an AI plugin for clinics would need software the program does not own.

Anthropic's `legal-clinic` plugin (GitHub repository anthropics/claude-for-legal) does not require any. It can work with Clio, a case management system, and with document storage in Google Drive, SharePoint or Box, through connectors. Its `cold-start-interview` setup skill says the core features work with local file access alone: intake, draft, client letter, research-start, deadlines, semester handoff and supervisor review.

During setup Claude checks which connectors are present. Features that lack a connector fall back to a manual alternative instead of failing silently. Without Box, for example, users paste documents instead of pulling them. The director can run the clinic's core work from the laptop's files.